**Deciding which failing test to fix first**

Impact (critical path versus edge case), frequency (always fails versus sometimes) and effort (quick fix versus major work) are the criteria one example Claude Code slash command uses to rank failing tests, after sorting them into flaky, consistent, and new versus existing. Every failure then gets a root cause hypothesis, suggested fix approach and estimated effort. The user may have the highest-priority failure fixed, receive detailed fix plans for all, or get a GitHub issue for each. This is the "Analyze test failures" command in `advanced-workflows.md`, in Anthropic's plugin-dev command-development skill.